# Runbook: validating a trimmed Linux image before a worker starts

Minimal images drop files that self-hosted Claude Managed Agents workers (beta) depend on. Run these checks whenever the base image changes. A worker here means the `ant` CLI or an SDK process that serves a `self_hosted` environment.

**Step 1. Confirm the location of Bash.**

```bash
ls -l /bin/bash
```

Checking with `command -v bash` is insufficient. The worker's `bash` tool executes `/bin/bash` directly and never consults `PATH`, so a copy in `/usr/local/bin` does not satisfy the requirement. All workers need this file, on Linux or macOS; the macOS file is the system Bash 3.2.

**Step 2. Check archive tools if the worker uses the TypeScript SDK.** It needs `unzip` and `tar` on the `PATH`, plus Node.js 22 or later. Skip this step for the Python and Go SDKs, whose standard libraries extract archives without further binaries.

**Step 3. Create the working directory.** `--workdir` is where the `ant` worker downloads skills and where tools read and write files. It must already exist at startup. If the flag is omitted, the worker uses `.`, meaning whichever directory it was launched from.

```bash
mkdir -p /workspace
```

That command suits Linux. On macOS the root volume is read-only and `mkdir` cannot create `/workspace`, so use a writable location such as a `workspace` directory in your home directory.

**Step 4. Start the CLI worker with machine-readable logs.** The default log format is `text`. Pass `json` when a pipeline ingests structured logs.

```bash
ant beta:worker poll --workdir /workspace --log-format json
```

This command expects `ANTHROPIC_ENVIRONMENT_ID` and `ANTHROPIC_ENVIRONMENT_KEY` to be set on the host.